# Design Note: Loading Connectors Early or Late in Claude

## The constraint

Connectors, the services a user connects to Claude, share conversation space with everything else. One connector takes up some of that space, and a handful seldom make a visible difference. A growing library is another matter, because the accumulated overhead can crowd out documents, code, and earlier turns of the conversation.

Claude's **Tool access** setting lets the user decide when and how connectors get loaded. Two of its three modes sit at opposite ends of a trade between space and immediacy. The third, Auto, is the default and lets Claude decide dynamically.

## Loading early: Always available

Every connector is loaded as the conversation starts. Claude can then use any of them right away, with no additional steps. The price is paid upfront, in conversation space.

## Loading late: On demand

No connector is loaded until Claude has searched for the right one for the request, and then only the most relevant connectors come in. Here the price is a possible extra step between the request and the use of the connector.

| Mode | What is loaded | When | Cost |
| --- | --- | --- | --- |
| Always available | All connectors | At the start of the conversation | More space used upfront |
| On demand | Only the most relevant connectors | After Claude searches | A possible extra step |

## What the user sees

The On demand search explains why Claude sometimes sends an additional message before it uses a connector. That search is one added interaction, and it keeps a conversation with many connected tools from reaching length limits.